Self-managed sandboxed execution runs Claude's tool-calling code in a restricted container that the developer operates. It provides safe programmatic tool calling on the developer's own infrastructure, with full control over the execution environment. On the other side, it is complex to build and maintain, and it requires managing both infrastructure and inter-process communication. It fits when security is critical and Anthropic's managed solution doesn't meet the requirements.